**Q: I copied an example prompt into my Python MCP server. It uses `base.Message` and `base.UserMessage`, but I never defined anything called `base`. Where is that supposed to come from?**

`base` is the FastMCP module that provides the message types for prompts, and you have to import it. When defining prompts in a Python MCP (Model Context Protocol) server built with FastMCP, include it next to the `FastMCP` import:

```python
from mcp.server.fastmcp import FastMCP
from mcp.server.fastmcp.prompts import base
```

The second line is an easy one to forget. With it in place, a prompt function can annotate its return type as `list[base.Message]` and return something like `[base.UserMessage(prompt)]`, where `prompt` is the instruction text you built. That list is what a client receives when it requests the prompt.